Moving a dependency-upgrade agent onto the team's own machines looks like a one-afternoon job to the lead of a small ticketing marketplace. Her colleague asks for a list of duties first.

In Claude Managed Agents (beta), a self-hosted sandbox makes the team the operator. A worker, the program that executes the agent's bash and file tool calls, runs on hosts that the team maintains. The team owns those hosts, their hardening, their network limits, and the environment key that the worker authenticates with. The company's own network policy decides what the sandbox can reach. File mounting, GitHub repository mounting and the sandbox lifecycle also become the team's work, whereas Anthropic manages all three in a cloud environment. On Claude Platform on AWS and Claude Models on Google Cloud (Anthropic managed), the worker uses the platform's credentials instead of an environment key.